**My Python Claude support bot lives entirely inside a Streamlit app. Is anything structurally missing for real-time customer use?**

An API service is missing. The example code in Anthropic's customer support agent guide consists of Python functions callable within a Streamlit environment, started for a test deployment like this:

```bash
streamlit run app.py
```

Deploying Claude as a real-time support chatbot requires an API service, and you can approach it in two steps. First, create an API wrapper, a simple layer that turns your code into an HTTP service. Second, build a web interface, a user-friendly web UI through which customers interact with the Claude-powered agent. The HTTP service could accept user input and return the Assistant response in its entirety.